A banking assistant shows the customer a confirmation screen for each action Claude proposes. When a customer asked to move money and freeze a card, the response held two tool requests, and the screen, built for one, displayed only the first. The developer's patch discards the extras.

Multiple tool calls in one response are the Claude API's default: Claude may request several at once. The supported way to limit this is a flag inside `tool_choice`, the parameter that controls when Claude uses tools:

```json
{"type": "auto", "disable_parallel_tool_use": true}
```

Adding `"disable_parallel_tool_use": true` forces Claude to use at most one tool per response, and any `tool_choice` value can include it. Paired with `auto`, Claude may still answer with no tool call. Some models, including Claude Opus 5.6 and Claude Sonnet 5.5, reject the forcing values `any` and `tool` with a 400, so `auto` is the pairing to use there.